**Recent messages or old chats lost when storage fills**

A full browser profile produces one of two outcomes. In Office on macOS and in Safari, a conversation too large to fit is no longer saved, so whatever was said after the last successful save is lost, while no older conversations are removed. Everywhere else, the oldest conversations are deleted to free space. Both outcomes are how Claude for M365 responds to running out of storage quota.